The Productboard connector for Claude comes with one prerequisite and one limit on visibility. The prerequisite is that a Productboard workspace admin needs to turn on MCP access before the connector can be used. The limit is that Claude sees only what the user can see in Productboard, the product management platform whose data the connector opens to Claude.